A platform engineer at a game studio wants each session to clone with a short-lived credential belonging to whoever started it, rather than with one shared key.

In a Claude Code self-hosted environment (public beta, Team and Enterprise plans), this goes in the `checkout` lifecycle hook, the script that replaces the runner's built-in clone. The hook receives the session's JWT in `CLAUDE_CODE_SESSION_ACCESS_TOKEN`. The steps are:

1. Verify that token with a standard JWT library against the JWKS endpoint under `CLAUDE_RUNNER_API_BASE_URL`.
2. Have the studio's own credential service issue a short-lived clone credential for the identity in the token's `act` claim.
3. Key the credential on `act.sub`, and don't require `act.email`, which the token carries only when the creating surface recorded it.

If the runner sits behind a self-hosted Agent Proxy, verifying the token works only when the runner registers directly.